**README: `pull-usage.sh`, a small collector for Claude token data**

The script downloads usage for a Claude Console organization from the legacy Usage and Cost API. It reads an Admin API key from `ANTHROPIC_ADMIN_KEY`.

**How it fetches.** The first call sends `starting_at`, `ending_at` and `limit=7`. When the response has `has_more: true`, the script keeps those three parameters unchanged and appends the `next_page` token as `page`:

```bash
curl "https://api.anthropic.com/v1/organizations/usage_report/messages?\
starting_at=2025-01-01T00:00:00Z&\
ending_at=2025-01-31T00:00:00Z&\
limit=7&\
page=page_xyz..." \
  -H "anthropic-version: 2026-10-21" \
  -H "x-api-key: $ANTHROPIC_ADMIN_KEY"
```

It exits after a response with `has_more: false`.

**Known limitations**

- The output is not live. Usage normally lands within about 30 minutes of a request completing, and sometimes later.
- The UTC minute, hour or day in progress is never present, because time buckets are returned only after they end.
- Buckets that closed in the past 30 minutes or so may be blank or undercounted. Run the script again later to fill them in.
- The script collects usage only. Anyone extending it to `/v1/organizations/cost_report` must parse each cost as a decimal string in cents of USD and divide by 100 to show dollars.

**Future of this tool.** The endpoint it calls is legacy. The Usage and Cost Analytics API, currently in beta, groups and filters usage and cost on more dimensions, is the one to use for new integrations, and accepts migration of existing ones such as this script. Feature requests for extra breakdowns should be evaluated against that API first.